A language-tutoring site keeps learners logged in for weeks through their Claude accounts. For one learner, the background renewal that always worked now fails, and the developer's code retries it in a loop while the learner watches a spinner.

The site uses Sign in with Claude, which is in beta on Claude Platform. It stores a refresh token, which it exchanges for new tokens without asking the learner to log in again. The failing refresh returns the error `invalid_grant`.

The right handling for `invalid_grant` on a refresh has two parts. First, the site treats the learner as signed out. Second, it sends them to sign in again with offline access, the permission that lets an app keep its access after sign-in. Offline access matters because a sign-in without it makes no sign-in connection, the lasting link that allows the site to get new ID tokens later.